**Q: One Skill per request, or can I combine them? (Claude API, Python.)**

You can combine them. Skills, which are uploaded folders of instructions built around a `SKILL.md` file, attach to a `messages.create` call through `container.skills`. That field is a list, so several Skills can be layered onto a single call. Add one entry per Skill:

```python
container={
    "skills": [
        {"type": "custom", "skill_id": report_skill.id, "version": "latest"},
        {"type": "custom", "skill_id": checklist_skill.id, "version": "latest"},
    ]
}
```

In this snippet, `report_skill` and `checklist_skill` are the objects returned by two earlier `client.skills.create` uploads. The request still needs the code execution tool enabled, which is required for Skills on the Claude API.